A parser written for basic Claude web search meets extra blocks after moving to `web_search_20260209` or a later tool version. On Claude 4.6 and later models and Claude Mythos Preview, those versions let Claude run searches from code and filter the results, a feature called dynamic filtering. The Messages API response then includes result blocks from the code execution tool, plus the nested search calls and their results. To tell which code execution call launched a given search, read the field on its `server_tool_use` and `web_search_tool_result` pair named `caller`.

```json
{"type": "web_search_20260209", "name": "web_search"}
```